A board-game company's rules assistant sends the same long rulebook at the start of every player's question. The developer, testing Claude through an official OpenAI SDK, wants the repeated rulebook cached and looks for a request field that turns this on.

The feature she wants is prompt caching, and it is not supported in Claude's OpenAI SDK compatibility layer, the feature that lets OpenAI SDK code call the Claude API. Since most unsupported fields in that layer are ignored without an error, a request that goes through is no sign that caching is active.

Prompt caching requires the native Claude API, so the rulebook requests have to move there. She can keep using the compatibility layer to judge Claude's answers to rules questions, because testing and comparing model capabilities is its primary purpose.